**Design note: a settings viewer for Claude Tag**

The viewer shows each Slack workspace's Claude Tag settings with a label for where every value comes from. Its data is the `settings` and `sources` of the objects returned by the Claude API's beta endpoint `GET /v1/organizations/claude_tag/slack_workspaces`.

**Refresh rule.** The `updated_at` field is the time Claude Tag's record of the workspace last changed. Any change to a setting moves it, yet so can a change to something that never appears in a response. The viewer therefore rereads the workspace when the value is later and announces a change only if the settings differ. It draws no conclusion about Bundles from the timestamp, because attaching or detaching one does not move it by itself.

**Labels for related channels.** Each source has a `type`, and two types refer to a channel setup other than the addressed one. A `slack_parent_channel` source is labelled "from the parent channel", meaning the channel that a code channel was started from. It carries a `slack_channel_id` with the `slch_` prefix, and it is relevant only to `instructions` and `environment_id`, the two settings a parent contributes.

A `slack_grid_channel` source is labelled "from another Grid workspace". The value belongs to the addressed channel as it is set up under another workspace of the same Slack Enterprise Grid, and the source's `slack` field gives Slack's identifiers for the channel there. A channel shared across the Grid keeps one Slack channel identifier in all workspaces that see it.

**Reply mode.** The `reply_mode` source names the channel if the channel stores a mode. When the request uses `include_inherited=true` and no mode is stored, the source is `default`, which the viewer labels "built-in default".